**Why several wallets can post to one inventory account**

Suppose a crypto organization on Tres Finance holds Ether in several wallets. If its inventory is tracked by asset class, all of those wallets use the same inventory account for that asset, an arrangement that lines up with the cost basis pool. This is how the `by_asset` cost basis mode works according to tres-erp-rule-suggestions, the ERP rule mapping skill in the TRES Finance plugin.